**Worked Example: From a Product Image to a Campaign in Higgsfield AI**

Suppose that a small agency has to promote a client's new running shoe using Higgsfield AI, an AI creative production platform. The agency is hypothetical, and each capability below comes from Higgsfield's Claude Marketplace listing.

1. **Set up a shared project.** The team keeps its work organized in a shared project with clear roles. Credits, the units in which Higgsfield tracks usage, are pooled across the team.

2. **Develop the idea in Claude.** A copywriter connects Higgsfield MCP, which links Higgsfield to Claude. In one Claude conversation, she works out the concept and generates images, videos, and voiceovers for it.

3. **Produce the ads.** A designer supplies a product image of the shoe, and Higgsfield turns it into video ads and social content. A product URL would also serve as the starting point.

4. **Make variations.** The client wants to reach both new and experienced runners on several channels, so the team makes variations for each audience and channel.

5. **Refine the visuals.** Higgsfield is meant to carry an idea through to a film or campaign in one place, so the team adjusts the visuals as it generates them. Its videos and images come from leading generative models available in one workspace.

6. **Review the spending.** The account lead checks credit usage, which Higgsfield tracks by project, by model, and by team member, to see where the budget went.